Claude Fable 5.2 has a prompting guide, "Prompting Claude Fable 5.2," that sets the model against earlier models in ten areas: effort calibration, finishing long tasks, approvals, code ownership, user-facing progress updates, subagent delegation, caution that builds up, prompts and harnesses designed for earlier models, final reports, and safeguard refusals. Claude Mythos 5.2 is covered by this guide too. Anthropic recommends reading it ahead of the general prompting techniques for current Claude models.